Analyzing several quarterly reports at once can be split so that one model plans and other model calls do the reading. An orchestrator, Claude Opus 5.5, turns the user's question about Apple's net sales into a specific extraction prompt. That prompt then goes to Claude Haiku 5.5 once per earnings PDF, so each sub-agent call sees only one quarter's document. This division of labor appears in the Python recipe "Using Haiku as a sub-agent" in the Claude Cookbook, dated March 13, 2024, where the per-document extraction is Step 5.